**Q: We keep hitting limits right before deadlines on our Claude Team plan. Is there a pay-for-more option, and does it cover Claude Code or just chat?**

There is, and it's called usage credits. A Claude Team plan organization can enable usage credits and prepay for them, which lets members keep working after they reach the usage included with their seats. The credits cover Claude, Cowork and Claude Code, so terminal coding work can continue along with chat. They are available to members on all seat types, Standard as well as Premium. Turning them on is done at the organization level, so raise it with whoever manages your Team plan.